**The `serviceAccount:` prefix on Anthropic's CMEK address**

`serviceAccount:` goes in front of Anthropic's service account address inside gcloud's `--member` flag when access to a Google Cloud KMS key is granted for Claude's customer-managed encryption keys (CMEK):

```bash
--member="serviceAccount:anthropic-cmek-client-us@gcp-anthropic-cmek-clients.iam.gserviceaccount.com"
```

The address after the prefix is the only principal that should receive access on Anthropic's behalf. Never substitute a service account address that arrived by email or chat.